Retry logic in a property management assistant works by copying the partial reply into the message history and asking again. That habit needs a check once maintenance tickets are created through streamed tool calls with `strict: true`, the Claude API setting that makes tool inputs follow a JSON Schema.

Suppose `claude-opus-5-6` begins a ticket for a leaking sink and the stream stops early at `max_tokens`. The `tool_use` block for that call is left open: it never got a `content_block_stop` event and its input is truncated. An open block must not be sent back in the next request, so the assistant drops it when it builds the new `messages` list. The rule is the same when the stream ended with `schema_enforcement_failed` or an `error` event. Creating the ticket is also off the table, because calls run only after `message_stop` with the stop reason `tool_use`.